**Q: I've used automated reviewers that bury a pull request in nitpicks and wrong guesses. How does the Code Review plugin from the Claude marketplace decide what to post?**

It filters by confidence. The Code Review plugin gives each finding a score on a 0-100 confidence scale, and only high-confidence issues are posted as comments. The default threshold is 80, so with default settings a finding scored 60 would not appear on the pull request, while one scored 90 would. According to the plugin's marketplace listing on claude.com, this approach dramatically reduces false positives and review noise.